The audit-support skill is part of the finance plugin in Anthropic's knowledge-work-plugins GitHub repository. It supports compliance work under SOX Section 404, which requires management to assess the effectiveness of internal controls over financial reporting. Its coverage includes classifying control deficiencies, remediating them and testing common control types. The skill states that it "does not provide audit or legal advice" and that all testing workpapers and assessments should be reviewed by qualified financial professionals.